**Are text-message login codes good enough, or should I bother with those physical key things?**

Anthropic recommends moving to passkeys or hardware security keys on every account that supports them. The advice appears in "Preparing your security program for AI-accelerated offense," among the steps for small organizations, solo developers and open-source maintainers who have no security team. Anthropic points to weaknesses in the usual alternatives: SMS codes can be intercepted, and passwords get reused. A hardware key, in Anthropic's words, "cannot be phished."